**Q: I'm forking the Slack × Claude Managed Agents bridge from claude-quickstarts. It deletes the route signature after delivery, so why the in-memory tracking and lock as well? And what must I not reorder?**

A: The signature, `slack_route_sig`, lives in session metadata, and deleting it remotely can fail. Two idle events for one session also carry different event ids. For these reasons the bridge remembers delivered sessions in memory and takes a per-session lock right after verifying the signature. Anthropic's quickstart gives forks two ordering rules. The verify call belongs between the metadata read and the first Slack call, and the delete of `slack_route_sig` belongs after the delivery.